# Checklist: retiring a Claude Code cloud environment

An Anthropic-hosted cloud environment is retired by archiving it. Neither the environment dialog nor the **Cloud environments** admin page offers a way to delete one. Self-hosted environments differ: an Owner can delete those from the **Cloud environments** page.

## Before archiving

- [ ] **Move scheduled tasks.** Archiving turns off the cloud scheduled tasks that use the environment, so point each of them at another environment first.
- [ ] **Wait for sessions that use network secrets.** Network secrets are API keys stored on the environment and attached to requests by Anthropic's agent proxy. Archiving can end a running session's access to them, so let those sessions finish.
- [ ] **Delete secrets you no longer want.** They can stay stored after the environment is archived.
- [ ] **Update your CLI default.** If you saved this environment with `/remote-env`, run that command again in the terminal and pick a different one.

## Archiving

* **An environment you created:** open it for editing, select **Archive environment**, and confirm.
* **A shared environment (Team and Enterprise plans):** an Owner archives it from the **Cloud environments** page in admin settings at claude.ai/admin-settings.

## Afterward

Sessions that were already running in the environment keep going. If one of them begins failing on API calls that relied on a network secret, lost access to the secret is a cause to check.

If you skipped the CLI step, cloud sessions created from the terminal, such as with `claude --cloud`, start in the fallback environment until you choose a new default with `/remote-env`.